A tabletop role-playing app keeps campaign lore and character histories for its game-master agent. Before each game night, the developer's code builds an opening message listing which folder holds what and which may be edited.

That message duplicates something Claude Managed Agents already provides. When a memory store (a beta collection of persistent text documents) is attached to a session and mounted in its sandbox, a short description of the mount is added to the system prompt automatically. It covers five things: the display name, the mount path, the access mode, the store's `description`, and any `instructions` given at attach time.

The developer's effort is better spent on those last two fields. Say what the store contains in its `description` when creating it, and put guidance for a single session, up to 4,096 characters, in `instructions`.